Restricting fetchable URLs to the output of chosen tools is done with an inclusion list when a Claude Managed Agents agent is defined in Terraform. At least 1 and at most 128 tools go in it, and duplicate names are not allowed. An inclusion list with nothing in it is rejected; allowing no tool's results is written as `none`. The Anthropic Terraform provider's `anthropic_beta_agent` resource exposes this list as `tools.agent_toolset_20260401.configs.web_fetch.url_sources.server_tool_results.only.tools`.

```terraform
# allow results of web_fetch alone
server_tool_results = { only = { tools = [{ name = "web_fetch" }] } }

# allow no tool's results
server_tool_results = { none = {} }
```